**UI framework options in the Zoom plugin's video-sdk/windows skill**

The `video-sdk/windows` skill in the partner-built Zoom plugin (anthropics/knowledge-work-plugins) describes three ways to integrate the Zoom Video SDK for Windows, a C++ library, with a UI framework. Win32 native uses the SDK directly with the Canvas API and is labeled best performance. WinForms (.NET) pairs a C++/CLI wrapper with the Raw Data Pipe. WPF (.NET) pairs a C++/CLI wrapper with BitmapSource conversion. The C++/CLI wrapper provides native-to-.NET interop.